**I listed a calendar server and a notes server in `mcp_servers`. Does one `mcp_toolset` entry cover the pair?**

Each server needs its own. The MCP connector, in beta on Claude's Messages API, lets a single request use several remote Model Context Protocol servers. Define every server in `mcp_servers`, then add one toolset per server to `tools`, with `mcp_server_name` matching the server's `name`:

```json
{
  "mcp_servers": [
    { "type": "url", "url": "https://mcp.example1.com/sse",
      "name": "calendar", "authorization_token": "TOKEN1" },
    { "type": "url", "url": "https://mcp.example2.com/sse",
      "name": "notes", "authorization_token": "TOKEN2" }
  ],
  "tools": [
    { "type": "mcp_toolset", "mcp_server_name": "calendar" },
    { "type": "mcp_toolset", "mcp_server_name": "notes" }
  ]
}
```

Merge these fields with `model`, `max_tokens` and `messages`, and send one `mcp-client` beta header that your platform accepts, for example `mcp-client-2026-11-21`.